A volunteer with a civic association has no particular dataset in mind. She wants to see how a national open data portal is arranged: which bodies appear on it, how material is grouped, and what labels are in use. CKAN MCP Server, a Claude marketplace plugin for CKAN-based portals such as dati.gov.it, lists organization and group exploration among its capabilities and names seven tools that fit her goal. Organizations have three: `ckan_organization_list`, `ckan_organization_show` and `ckan_organization_search`. Groups have a matching three: `ckan_group_list`, `ckan_group_show` and `ckan_group_search`. The two sets follow the same pattern of list, show and search. Tags differ, since the listing names a single tool for them, `ckan_tag_list`, with no show or search counterpart. She can add CKAN MCP Server to Claude from its page at claude.com/marketplace/plugins/ckan-mcp-server.